One meeting a month, lasting no more than 60 minutes, is the initial time commitment for following the Model Context Protocol (MCP) interest group on finance, which is called the Financial Services Interest Group (FSIG). Three things can lead its Facilitators to reconsider and meet more often: topics that keep recurring, interest that is sustained, and the number of agenda items that participants propose.